An escape-room chain prototyped the on-demand runner for its puzzle-scripting agent in Python, but the rest of its stack is TypeScript. The developer wonders how much must be redesigned.

Nothing structural changes. Webhook-driven wake for a Claude Managed Agents self-hosted worker (the process that executes an agent's tools on your infrastructure) has the same shape in the TypeScript SDK, with camelCase option objects. `client.beta.webhooks.unwrap(body, {headers})` verifies the delivery. For a `session.status_run_started` event, this drain follows:

```typescript
async function drain() {
  for await (const work of client.beta.environments.work.poller({
    environmentId,
    environmentKey,
    blockMs: null,
    reclaimOlderThanMs: 2000,
    drain: true,
    autoStop: false
  })) {
    await client.beta.environments.work.worker({ workdir }).handleItem({
      workId: work.id,
      environmentId,
      sessionId: work.data.id,
      environmentKey,
      workSecret: work.secret
    });
  }
}
```

Start `drain()` as a detached promise and acknowledge the delivery without awaiting it, since a session run outlives the webhook timeout. Keep the process alive until the promise finishes.